**I have a Python script and some notes on how to use it. How do I turn that into something Claude can use as a Skill through the API?**

Package them as a Skill bundle, which is simply a directory. At its top level, add a file named `SKILL.md` that opens with YAML frontmatter containing two fields, `name` and `description`:

```yaml
---
name: financial-analysis
description: Helps analyze financial data.
---
```

Your script and any other supporting resources go in the same directory as `SKILL.md`. After that, upload the bundle to the Claude API. The upload makes it available as a custom Skill in your workspace, where any API key with access to that workspace can use it.